A head of innovation at an insurer has to propose a way for her company to find out what new AI models can handle. She is looking for a financial firm that has a dedicated place for trying models on hard problems.

Millennium has one: its internal AI lab. Anthropic's article of August 6, 2026 says that Millennium is using the lab to pressure test Anthropic's latest Claude models against ambitious use cases, to continue pushing the frontier, and to put Claude to work innovating in a fast-paced environment. The lab is also where building happens. As of that date, Millennium's risk experts were developing the firm's digital risk analyst there, an AI teammate for its risk managers, with Anthropic's research and applied AI teams working alongside them.